"Safety Case" is the term Enterprise Frontier Safeguards on Claude Platform uses for Anthropic's request that your team investigate a set of messages. Each one has three steps. First, Anthropic writes a JSON file to your Case bucket, plus a Transcript file for every message it has a copy of. Your team then investigates and puts a response file in that bucket. Finally, Anthropic closes the case. The feature is in beta and is available under your agreement with Anthropic, such as the Internal use only terms, the Commercial Terms of Service and the Service Specific Terms.